**Q: Checking my memory: a Claude Code hook of the `mcp_tool` type can be made to block the action when its own call fails, just like a command hook. Correct?**

A: Correct, as of Claude Code 2.1.328. That version added the failure option for `mcp_tool` hooks, matching what command hooks and HTTP hooks have. The setting on the hook is:

```json
"onFailure": "block"
```

With it in place, a hook whose call fails blocks the action. The option therefore covers three hook types from 2.1.328 onward: command, HTTP and `mcp_tool`.